Kwame logs which version of the code each check covered. When he uploads a zip downloaded from his Git host, the result includes a commit. When he zips the folder by hand, that value is empty, and the branch is always empty.

Both results are expected from Validate Plugin Marketplace Archive in the Plugins API for Claude Enterprise organizations. For an uploaded `.zip`, the report's `commit_sha` is the commit recorded in the archive's comment, which a Git host's download writes. If the comment records no commit, the field is null. The value is not verified, so Kwame should treat it as a label carried by the file and not as proof of its contents.

The `ref` field names the branch read when a repository is validated. For an uploaded archive it is null, so his own script has to record the branch.